**I've been an illustrator for fifteen years. If AI handles more of the making, where does my effort actually go?**

According to the Production Lens lesson in Claude Academy's AI Fluency for Creative Work course, AI shifts creative effort from execution to direction. Effort is one of the lesson's three production constraints, along with Time and Resources, and AI moves it rather than simply removing it. Direction depends on two things: knowing what you want and recognizing quality. For an illustrator, that means being clear about what a piece should be and being able to tell whether a result is good. The shift is an instance of the lesson's wider point that technology tends to rearrange constraints instead of only reducing them.